The "Models" tab of a custom role in Claude Enterprise holds that role's model access and effort limits. After clicking the role, or "Add role" to create one, select the tab and switch each model on or off under Model access. The gear icon next to a model sets the maximum effort level (computation per response), which can't exceed the organization's cap. Click "Save" to finish. Models disabled at the organization level are listed but can't be enabled until they are turned on for the organization, and the role's default model must be one the role grants.